**Q: Who decides what data a Clinical Trial Forecast run is allowed to draw on?**

The person who launches the run decides. Clinical Trial Forecast is a skill in Anthropic's anthropics/life-sciences GitHub repository that estimates the probability that a registered clinical trial meets its goal. Its reference file `reference/sources.md` sets out which sources each step of a forecast run may use, and how. The file names two kinds: the run's own files, and outside tools that the person allowed. A run may have only the first kind, only the second, or both, and that choice is made at launch.